**The lockfile step of my `ant apply` workflow gets rejected on `git push` because the branch has protection rules. Do I have to remove the rules?**

You can keep them and grant an exception. When GitHub rules block direct pushes to the default branch, the workflow can't deliver `claude-lock.json`, the file where the `ant` CLI records which Claude API resources it created. The fix has two parts:

1. Add a GitHub App to the ruleset's bypass list.
2. Set `token` in the workflow's `actions/checkout` step to that app's installation token.

Do this before the next apply. If a run's lockfile never lands on the default branch, the following run creates the new resources a second time, scheduled deployments included, or refuses to apply if the first run also updated a resource.